The Zoom Meeting SDK Web skill, named `zoom-meeting-sdk-web`, states that its documentation is "Based on Zoom Web Meeting SDK v3.11+". The skill belongs to the partner-built Zoom plugin in Anthropic's knowledge-work-plugins repository and covers embedding Zoom meetings in web applications through the full-page Client View or the embeddable Component View.